**Drawing an architecture diagram for Claude Managed Agents on Kubernetes. Which component talks to the work queue, and where does the environment key live?**

Both belong to the dispatcher. Anthropic's `cma-sandboxes` Helm chart runs one sandbox per session for self-hosted Managed Agents (beta), and the dispatcher is the part that polls the environment's work queue. It assigns each session a pod, and all messages in a session go to that session's sandbox.

Show the environment key on the dispatcher alone, because the sandbox pods never hold it. For the pods, your diagram should show three properties: they run under gVisor, they sit behind the chart's network policies, and each one has a filesystem and resource limits of its own.